**Q: I dug up an old script that calls `scvi.data.setup_anndata`. Am I right that this is the deprecated style and the call now belongs on the model class?**

You are right. The scvi-tools 1.x release introduced breaking API changes, which the scvi-tools environment reference in Anthropic's Bio-Research plugin lays out. The deprecated 0.x `scvi.data.setup_anndata(adata, ...)` became `scvi.model.SCVI.setup_anndata(adata, ...)`, and `scvi.data.view_anndata_setup(adata)` became `scvi.model.SCVI.view_anndata_setup(adata)`. The 0.x `scvi.data.register_tensor_from_anndata(...)` is now built into `setup_anndata`.

```python
# OLD (0.x) - DEPRECATED
import scvi
scvi.data.setup_anndata(adata, layer="counts", batch_key="batch")
model = scvi.model.SCVI(adata)

# NEW (1.x) - CURRENT
import scvi
scvi.model.SCVI.setup_anndata(adata, layer="counts", batch_key="batch")
model = scvi.model.SCVI(adata)
```